Ahead of a large change, or in a code review, it is often useful to see Claude's plan first. The Claude Agent SDK serves this need with the permission mode `"plan"`, passed as `permission_mode` in Python or `permissionMode` in TypeScript. Claude spends the session exploring and planning. A matching allow rule does not auto-approve an edit made through Claude's file tools in this mode, and such edits are sent to the `canUseTool` approval callback anyway.